Operators of a self-hosted Claude Managed Agents (beta) environment can check how deep its work queue is, along with figures for pending items and workers. One `GET` request to `/v1/environments/{environment_id}/work/stats`, authenticated through `x-api-key`, returns this information. The call is named WorkQueueStats, and Python and TypeScript expose it as `stats` under `client.beta.environments.work`.